`output_config.format` configures structured outputs, the Claude API feature to use when a forced tool call existed only to obtain JSON from Claude. Forcing a call means sending `tool_choice` `{"type": "any"}` or `{"type": "tool", "name": ...}`, and Claude Opus 5.6 and Claude Sonnet 5.6 answer both with a 400. So do Claude Opus 5.5, Sonnet 5.5, Fable 5.1 and 5.2, and Mythos 5.1 and 5.2. If the tool has a real action to run, the alternative is different: `{"type": "auto"}`, an instruction in the prompt, and a retry when no call is made.